**Q: The Quality Supervisor plugin has a bunch of different analyses, and honestly I wouldn't know which to pick. Is there something in it that decides for me?**

There is a component named `quality-supervisor`. The Claude marketplace listing for the plugin calls it an "Autonomous QA quality supervisor for Qase". It routes quality questions to the right analysis, and the listing names four of them: coverage gaps, failure triage, flakiness and release readiness. It produces evidence-backed reports.

The plugin also includes a component listed as PreToolUse. Its description in the listing is "Runs before a tool call".